**Q: I asked Claude Code to pipe some text into `pbcopy` on my Mac, the command failed, and Claude told me to try `/copy`. Where did that suggestion come from?**

It came from the sandbox guidance that Claude Code gives Claude. Clipboard commands such as `pbcopy` can fail when they run inside the sandbox. Claude Code 2.1.267 (September 9, 2026) improved that guidance so Claude suggests the `/copy` slash command when such a clipboard command fails there.

The change concerned what Claude recommends after the failure. It wasn't described as making `pbcopy` itself work in the sandbox. When you hit this case, take the suggestion and type the command at the Claude Code prompt:

```text
/copy
```